The developer of a travel-planning chatbot finds that a timestamp in the system prompt has been breaking the model's reasoning between turns. She removes it, deploys, and sees trips already being planned break again on their next request.

Her correction was itself an edit. On Claude API models with preserved thinking, Sonnet 5.5 and later among them, each `thinking` block carries a `signature` recording the conversation that produced it, and the API requires later requests to match. Deleting the timestamp changed `system` for conversations whose reasoning was produced under the old text. A fix that alters `tools` or the opening message has the same effect.

The rollout should distinguish old conversations from new ones. A conversation already running keeps the `system`, `tools` and opening message from its last successful request. New conversations start with the corrected versions, which are stored and replayed from then on.